**Setting up automation to register end customers as Claude user profiles. I was told that service accounts need org-wide admin for this. True?**

That's more than you need. For a service account credential that creates or manages user profiles on Claude Platform, either the developer or the admin role works, and the role can be held in the organization or in the workspace. A service account with the developer role on the workspace is enough.

The rule differs for people: a person's credential needs the developer, admin, owner, or primary owner role in the organization. In both cases, use an access token with the `workspace:developer` scope, for example from Workload Identity Federation, for the organization that serves your end customers.